**`server_api` or `workload_api`: what's the difference, and when would I switch?**

Both are connection blocks for the SPIRE OIDC Discovery Provider, the service that publishes the signing keys Anthropic uses to validate SPIRE tokens for Claude API Workload Identity Federation.

With `server_api`, the provider connects to SPIRE Server's privileged API socket, which it must be able to reach:

```text oidc-discovery-provider.conf
server_api {
    address = "unix:///run/spire/sockets/private/api.sock"
}
```

With `workload_api`, the provider obtains the bundle through a SPIRE Agent's Workload API instead. That block takes two fields, `socket_path` and `trust_domain`.

Switch to `workload_api` in either of two cases: the provider should not have access to the Server API, or it runs on a node that cannot reach SPIRE Server.